**Q: I just moved into sales management and I'm trying to see how the job breaks down. How does Anthropic's Travis Bryant organize the work he runs through Claude Cowork?**

Travis Bryant, who runs US mid-market go-to-market at Anthropic, sorts his work into three cadences. The daily one is customer call prep. The weekly one is the forecast rollup that goes to Anthropic's sales leadership. The quarterly one is territory and prospect-list work across his full 4,000-account book. Bryant says each is a lot of work on its own and that "doing all three well used to be impossible." By his account, Claude Cowork now handles the data assembly and reformatting, which leaves him more time for customer conversations and strategic decisions.